**Q: Monitoring channel vs. incident channel in claude-tag-oncall: what's the difference?**

The claude-tag-oncall plugin for @Claude in Slack cares about two kinds of channel. An oncall or monitoring channel is a team's standing channel, the place where its alerts land and where the rotation talks day to day. A workspace usually has several of these, one per team or rotation. An incident channel is short-lived and opened per incident, though a shared alerts feed also falls under this kind. Nothing is set up by hand in an incident channel. The distinction matters because each part of the plugin is meant for particular channels: setup, for example, runs in the monitoring channel.